**Show side panel** is one way to open another pane in the Claude Desktop Code tab: show the panel if it's hidden, then pick a pane from its list or **+** menu. If you have **Terminal**, **Changes** (the diff view), **Browser**, and **Files** buttons, click the one you want. When a button is missing, select the pane from **View options** or **More > View options** in the **⋯** menu after the session title. **Background tasks** and **Plan** open from the side panel or those menus once the session has something to show in them.